**What Claude receives when a `PreToolUse` hook blocks a Bash command**

A `PreToolUse` hook in Claude Code runs before a tool call and can block it by exiting with code 2. When such a hook on the Bash tool blocks a command this way, the script's stderr goes to Claude as the tool's error. For a script named `no-rm.sh` that rejects `rm` commands, the error names the event and tool, then the script path, then the stderr text:

```text
PreToolUse:Bash hook error: [${CLAUDE_PROJECT_DIR}/.claude/hooks/no-rm.sh]: Blocked: rm commands are not allowed
```